**Beta headers and the switch for async tools in Claude Managed Agents**

Claude Platform uses beta headers to open experimental features and new model capabilities to developers before those become part of the standard API. Async tools in Claude Managed Agents are one of these beta features. They let an agent continue its work and reply to messages while its tool calls are still running, instead of being held up until each result arrives.

Three things must be in place before a session can use the feature.

First comes the header. The required value is `managed-agents-2026-04-01`, and it is the only beta header listed for async tools. No second header is dedicated to asynchronous behavior.

Second comes the session setting. Async tools are turned on for one session at the time it is created, through the `async_tools` field:

```json
{
  "async_tools": {"type": "enabled"}
}
```

This fragment shows only the field that concerns async tools. It is not a full request for creating a session.

Third comes the model, which must be one that the platform lists for the feature. Async tools are offered through the Managed Agents API on three platforms, and all three carry Beta status:

| Platform | Status | Listed models |
| --- | --- | --- |
| Claude API | Beta | 14 |
| Claude Models on Google Cloud (Anthropic managed) | Beta | 14, the same ones as the Claude API |
| Claude Platform on AWS | Beta | 11 |

Because the counts differ, a developer checks the model against the list for the platform where the session will run.